Counting message batches across all pages of the Claude API's batch list takes one loop in Go, with no code for moving from page to page. The Anthropic Go SDK requests more pages automatically while the loop runs, and the program checks `iter.Err()` afterward to see whether an error occurred. The methods that provide this are named `.ListAutoPaging()`:

```go
iter := client.Messages.Batches.ListAutoPaging(context.TODO(), anthropic.MessageBatchListParams{
	Limit: anthropic.Int(20),
})
count := 0
for iter.Next() {
	fmt.Println(iter.Current().ID)
	count++
}
if err := iter.Err(); err != nil {
	panic(err.Error())
}
fmt.Println(count)
```